**Q: Does kicking Claude out of a Slack channel erase its history there?**

No. Removing Claude with this command stops it from responding in the channel:

```
/remove @Claude
```

Claude Tag deletes nothing when that happens. The channel's memory (the notes Claude saved), its routines, and its past sessions stay on record, and re-adding Claude picks them back up.

Routines, the scheduled and run-once tasks set up in the channel, aren't paused by the removal. They keep firing while Claude is out of the channel, but they can't post there. If your organization has a retention period for sessions, it can later delete the past sessions once they've been inactive for longer than the period.